**Is `stop_reason: "end_turn"` enough to know that the backup Claude model wrote the reply?**

No, because that value doesn't say whether a fallback ran at all. With server-side fallback (Messages API beta, `server-side-fallback-2026-07-01`), make two checks. First, look in `usage.iterations` for an entry whose `type` is `fallback_message`, which tells you that a fallback model ran. Second, confirm that `stop_reason` is anything other than `refusal`, which tells you that it answered. This trimmed response passes both, with `FALLBACK_MODEL_ID` standing in for the real ID:

```json
{
  "stop_reason": "end_turn",
  "usage": {
    "iterations": [
      { "type": "message", "model": "claude-opus-5-5" },
      { "type": "fallback_message", "model": "FALLBACK_MODEL_ID" }
    ]
  }
}
```

A `fallback_message` entry alongside `stop_reason: "refusal"` means that a fallback ran and the request still ended refused.